A team on Vertex AI that needed a million tokens of context had to wait two weeks longer than teams on Amazon Bedrock or the Claude API. The latter two got beta support in Claude Sonnet 4 on August 12, 2025, while Vertex AI availability came on August 26, 2025, the day Anthropic also raised the related Claude API rate limits for Claude Sonnet 4. The feature in question was the 1M token context window.